Planning and integrating a code change can run on `claude-opus-5-6` while reviewing it and testing it run on `claude-sonnet-5-6`, all within one Claude Managed Agents (beta) multiagent session. The roster in the lead's `multiagent` config holds agent IDs, and each specialist brings its own configuration into its thread. The choice is therefore made when each agent is created, through the `model` argument of `client.beta.agents.create` in the Python SDK (other arguments omitted):

```python
test_writer = client.beta.agents.create(
    name="Test writer",
    model="claude-sonnet-5-6",
    ...
)
lead = client.beta.agents.create(
    name="Engineering lead",
    model="claude-opus-5-6",
    ...
)
```